**I assumed any rejection counts as a pass when testing our Keycloak realm for self-hosted Claude Managed Agents grants. Does the exact error code matter?**

Yes. Two of the test changes require a specific `answer` in the session's deployment log, and the codes differ.

| Temporary change in Keycloak | Required `answer` |
| --- | --- |
| A different **Custom audience mapping** value on the deployment's client | `invalid_grant` |
| A `jwt-claim-enforcer` claim name that grants lack, such as `platform_test` | `invalid_request` |

The mapping normally points to the realm's issuer URL, and the executor normally limits the `platform` claim to `managed_agents`. Restore those values after each test call and confirm that the same call works. If a test doesn't log its required value, fix that check and repeat every test.